**`typeof SharedArrayBuffer` and `window.crossOriginIsolated` checks**

`typeof SharedArrayBuffer === 'function'` is a browser-side test for whether SharedArrayBuffer is available to the Zoom Meeting SDK for Web. When the expression is false, HD features will be limited. `window.crossOriginIsolated` is an alternative check that reports whether the page is cross-origin isolated.

```javascript
if (typeof SharedArrayBuffer === 'function') {
  console.log('SharedArrayBuffer enabled!');
} else {
  console.warn('HD features will be limited');
}

console.log('Cross-origin isolated:', window.crossOriginIsolated);
```